Someone who wants to build, test and run AI phone agents from inside Claude needs Claude to reach the workspace where those agents live. The Claude marketplace on claude.com lists a connector that provides this link for ThunderPhone, a voice AI platform whose agents both answer incoming calls and place real outgoing ones. Once the ThunderPhone connector is added, Claude works with the user's own ThunderPhone workspace.